### Deadline tomorrow, skip the harness tests?

**Asker:** I have to deliver Claude API eval results by morning. Can I drop the harness self-checks and go straight to the full run?

**Answer:** Keep them, because they take only minutes. The self-check is two runs through the whole pipeline. One is an oracle: the reference answers, or a variant that should score near 100%. The other is a null baseline: empty output, a constant answer, or the majority class. An oracle that doesn't pass means a broken harness or grader, and a null baseline that doesn't fail means the grader is too lenient. Together the two runs catch most wiring bugs before you have paid for a full pass.